`clock.settle()` lets a Claude Code mod test see what a dispatch does before it answers. The test starts the dispatch unawaited, then runs the line below, then looks at the state, and the clock stays where it was:

```ts
await clock.settle()
```

`$.ui.press({ plugin, key })` is another helper available in mod tests. It presses a `Button` that the test rendered, in the way a click in the terminal does.